Sunita wants to stop Claude Code from ever running a certain cleanup command in her team's repository. Her attempt so far is a line in capital letters in the project's instruction file.

That file, `CLAUDE.md`, solves a different problem. It tells Claude how the project works so that it makes good decisions, and it suits the guidance she'd give a new teammate: project conventions, build commands, and where files belong. To block an action in Claude Code, she needs permissions or hooks. After setting them up, `/permissions` shows the resolved allow and deny rules, and `/hooks` shows active hook configurations.

One warning applies. A Bash or PowerShell permission rule can miss the same command written another way, so Sunita should not treat such a rule as a security boundary.